Turning on caching or streaming, or adjusting limits, may look like an obvious speedup for a Claude API application, yet none of these counts as a success on reputation alone. Workloads differ, so two pieces of evidence from the application's own workload are needed: a timing showing a shorter wait, and a run of the project's quality eval showing that answers did not get worse. This two-part test for declaring a win is a fixed ground rule of the claude-api skill's `/claude-api latency-optimize` workflow.